**From an error message to an applied fix**

An error has appeared and you need to find and repair its source. Tell Claude Code what you see, for instance "I'm seeing an error when I run npm test". Before any edit, request options with something like "suggest a few ways to fix the @ts-ignore in user.ts". Once you have a suggestion you want, say "update user.ts to add the null check you suggested". Reporting, asking for recommendations and applying make up the three-step bug-fixing recipe in Claude Code.